**Two results for the same call can't share a message**

An application has written "120 of 228 tests done so far" into the last `user` message as a running result, Claude's response isn't in `messages`, and now the test job is stopped. Appending a second `tool_result` for the same call would break a Claude API limit of one result per call in a message. The application overwrites the earlier block and copies its test output into the new one, since the overwritten text would otherwise disappear. The new block is the `failed` result that ends the async tool call early.